**Configuration briefing: what the written-consent skill reads and where it writes**

`/written-consent` belongs to the corporate-legal (Corporate Counsel) plugin in Anthropic's GitHub repository anthropics/claude-for-legal. It drafts a board's or committee's unanimous written consent in house format, starting from precedent found in a consents repository. Multi-resolution consents, director conflict flags, state-law notice requirements and signatory tracking are within its coverage, and it carries a scope warning for major one-off actions.

**Practice profile.** The first thing the skill tells Claude to load is the Board & Secretary section of `~/.claude/plugins/config/claude-for-legal/corporate-legal/CLAUDE.md`. That section supplies the consents repository, resolution language, state of incorporation and board composition.

**Matter workspaces switched off.** A matter workspace holds the context and files for one matter. Whether workspaces are in use is recorded under `## Matter workspaces` in the practice-level CLAUDE.md. When `Enabled` is `✗`, which is the default for in-house users, the skill works from practice-level context alone and the matter machinery stays invisible.

**Matter workspaces switched on.** With no active matter, Claude is to ask: "Which matter is this for? Run `/corporate-legal:matter-workspace switch <slug>` or say `practice-level`." For an active matter, the instruction is to load its `matter.md`, which provides matter-specific context and overrides, and to write outputs to the matter folder:

```
~/.claude/plugins/config/claude-for-legal/corporate-legal/matters/<matter-slug>/
```

**Separation between matters.** One setting governs access across matters. The skill directs Claude never to read another matter's files unless `Cross-matter context` is `on`.